The owner of an online bookshop wants several recommended titles to appear side by side in the chat, each with something the customer can act on, and to slide sideways when they don't all fit.

That is the carousel template in the widget-templates reference of the `build-mcp-app` skill, from the mcp-server-dev plugin in anthropics/claude-plugins-official. It presents multiple items, such as product picks or search results, with actions in a horizontal scroll rail. The `.rail` is a flex container with `overflow-x: auto`, its scrollbar hidden by two rules, and it holds fixed-width cards:

```html
<style>
  .rail { display: flex; gap: 10px; overflow-x: auto; padding: 12px; scrollbar-width: none; }
  .rail::-webkit-scrollbar { display: none; }
  .card { flex: 0 0 220px; border: 1px solid #ddd; border-radius: 6px; padding: 10px; }
</style>
<div class="rail" id="rail"></div>
```

With `flex: 0 0 220px`, each book's card stays 220 pixels wide.